**Comparison: tracking a renewal versus acting on it**

Anthropic's claude-for-legal repository has a commercial-legal plugin whose renewal-tracker skill draws a line between two kinds of work on a contract renewal.

| | Tracking | Acting |
|---|---|---|
| How the skill classes it | Research | A consequential legal step |
| Examples | Surfacing the deadline and the business owner | Sending a notice of non-renewal, letting an auto-renewal fire, countersigning a renewal form |
| Effect | The team learns when to decide | The user commits to another term or terminates the relationship |

Tracking is the skill's own job, with stated limits. It does not cancel contracts and does not decide whether to renew. Nor does it read contracts to find renewal dates, a task done at review time, so an entry in its renewal register with no renewal date was added by hand and needs someone to complete it.

Acting is gated. Ahead of any acceptance or decline, Claude is told to check the `## Who's using this` section of `~/.claude/plugins/config/claude-for-legal/commercial-legal/CLAUDE.md`. When the role there is Non-lawyer, Claude is to ask whether an attorney has reviewed the step, and the instruction is firm: "Do not proceed past this gate without an explicit yes."

A non-lawyer who has not seen an attorney receives a one-page brief to take to one. Its contents are the counterparty, current term end and cancel-by date, renewal price mechanism, the result of doing nothing, alternative vendors, and three questions for the attorney before the window closes. For a referral service, the skill points to the user's professional regulator. It names the state bar for the US, the SRA or Bar Standards Board for England & Wales, and the Law Society for Scotland, Northern Ireland, Ireland, Canada and Australia.